Soon after a network engineer at an insurance company reconfigured a proxy, underwriters complained that Claude's replies in Word and Excel stall or fail when they should arrive bit by bit.

The company runs the Claude for M365 add-ins through an LLM gateway, a connection path that routes requests through a gateway such as LiteLLM, Portkey, or Kong to the chosen provider. Replies that arrive progressively are streaming responses. When they fail or hang, the engineer should verify that the gateway supports Server-Sent Events (SSE) pass-through. Some proxy configurations strip or buffer SSE connections, which prevents streaming responses from reaching the add-in. The recent proxy change is therefore worth examining for either behavior.